**Q: I'm a new clinic student and I opened the Illinois plausibility-bands file in Claude's legal-clinic plugin. How am I meant to read that table, and is the range my actual deadline?**

The range is not your deadline. In the Claude for Law School Clinics plugin, the Illinois file is meant to have one row for each deadline type that the clinic sees regularly. Each row has three columns: "Deadline type", "Typical range from triggering event", and "Notes". The file describes the typical range as "a plausibility window, not a holding." The Notes column is where the governing rule is cited, so that you have something to recompute the deadline against. For the Illinois civil notice of appeal, for example, Notes points to IL Sup. Ct. R. 303(a) and says to confirm it.